# Decision guide: four Claude Code variables from August 2026

Match the need to the variable, then check the conditions.

| Need | Variable | Release |
|---|---|---|
| Keep a runaway build from stalling the session | `CLAUDE_CODE_TOOL_MEMORY_LIMIT` | 2.1.233 (August 14, 2026) |
| Change how long WebFetch caches URLs | `CLAUDE_CODE_WEBFETCH_CACHE_TTL_MS` | 2.1.233 (August 14, 2026) |
| Restore the todo tools | `CLAUDE_CODE_ENABLE_TODO_TOOLS=1` | 2.1.233 (August 14, 2026) |
| Stop `/goal` check-ins | `CLAUDE_CODE_GOAL_CHECKIN_MINUTES=0` | 2.1.234 (August 17, 2026) |

**Do your builds run on Linux?** The memory variable was added as opt-in memory cgroup support for Bash tool commands on Linux. It was not announced for other platforms.

**Is 15 minutes the wrong cache lifetime?** The WebFetch variable configures the TTL (time to live) of the session URL cache. The default stayed at 15 minutes, so leave the variable unset if that suits you.

**Does your workflow depend on task tracking?** TaskCreate, TaskGet, TaskUpdate, TaskList and TodoWrite became unavailable on Opus 4.8, Sonnet 5, Fable 5, Mythos 5 and newer models. Set the variable to `1` if you use one of those models and want the tools back.

**Should a goal wait quietly?** In 2.1.234, Claude began checking in on background tasks that kept a `/goal` waiting for 30+ minutes, where it had previously waited indefinitely. A value of `0` opts out of those check-ins.